How can a developer confirm that Anthropic reaches a newly deployed verdict server and reads its answer? The developer exposes the server at a public `https://` URL and hands that URL to an administrator, who enters it as the endpoint and tests it. The outcome reports whichever verdict came back, which completes a first round trip. This control is **Test connection**, part of setting up Inference hooks, which only Claude Enterprise organizations have.